Skill and plugin security scanning, which checks a Claude Enterprise organization's skills and plugins for signs of misuse, leaves out skills that were created with Claude and saved before November 13, 2026. Those skills keep working without a scan. The exception lasts only for the saved version: the next version of such a skill is scanned.